A new hire at a wind farm maintenance contractor asks why her manager keeps saying that clean power means far more equipment to look after. She had assumed that the workload would be about the same as at a conventional plant.

Dr. Sean Otto, Senior Director of Data Science and Analytics at AES, described this problem in Anthropic's case study of the global energy company. In his words: "With traditional power plants, you might have one large turbine generating a gigawatt of power. But with wind energy, each turbine only generates 1.5 megawatts, so you need 75 to match that output. Instead of maintaining one piece of equipment, we're now managing 75 separate assets." By Otto's account, moving to renewables multiplied the assets that AES has to manage and maintain. That growth pushed AES to rethink its safety processes, and it went on to automate audits with Claude on Google Cloud.